**I tried `installation_settings.delete(...)` in the Anthropic Python SDK for a plugin's group setting. Is that the wrong name?**

The method you want is `remove`. It wraps the Plugins API's `DELETE` endpoint for installation settings, which is available to Claude Enterprise organizations and needs an Enterprise Admin API key with the `write:plugins` scope.

```python
client = anthropic.Anthropic()

removed_setting = client.organization.plugins.installation_settings.remove(
    "rbac_group_01F3xQqQzXyWvUtSrQpOnMlK",
    plugin_id="plugin_01Hq3vX8kZcN2mB7pR4tY9wL",
)

print(f"plugin_id: {removed_setting.plugin_id}")
```

The leading positional argument is the target whose setting you are deleting, here a group ID. The plugin goes in the `plugin_id` keyword argument. One call removes the setting of one target on an organization-owned plugin, and the object you get back exposes `plugin_id`.